Lena wants to ship her agent-powered command-line tool as one executable made with `bun build --compile`. The difficulty is that a Claude Code binary embedded this way sits inside the compiled executable's virtual filesystem, and she needs a copy outside it to point the SDK at.

Version 0.3.144 of the Claude Agent SDK for TypeScript added the `@anthropic-ai/claude-agent-sdk/extract` export for `bun build --compile` consumers. Using it takes three steps:

1. Import the platform native binary with `with { type: 'file' }`, which gives her `binPath`.
2. Call `extractFromBunfs(binPath)` to copy the binary out of the virtual filesystem.
3. Pass the result to `options.pathToClaudeCodeExecutable`.

The helper is imported like this:

```ts
import { extractFromBunfs } from "@anthropic-ai/claude-agent-sdk/extract";
```